**Q: I've already gone through Archera's commitment plan tools. What else does the connector expose to Claude?**

Apart from its plan tools, the Archera connector for Claude, which links Claude to an AWS, Azure and Google Cloud commitment portfolio, lists twelve more tools in the Claude marketplace. Seven are commitment tools:

```
commitments
commitments_metrics
commitments_summary
commitment_attributes
commitment_comparison
commitment_details
commitment_types
```

Three are SKU catalog tools:

```
catalog_sku_attributes
catalog_sku_details
catalog_sku_offer_comparison
```

The remaining two are `apply_exchange_recommendations` and `cost_explorer`. Among the commitment tools, `commitments_metrics` and `commitments_summary` use the plural prefix, while `commitment_details` and three others use the singular.